`onStartCaptionsRequestReceived` is called when someone asks to start captions, and it takes an `ICCRequestHandler* handler`. A comment in the Zoom plugin's Windows Meeting SDK captions example marks this method as the spot where the host can approve or deny the request. The example does neither: its body only prints that a request arrived.

```cpp
void ClosedCaptionControllerEventListener::onStartCaptionsRequestReceived(
    ICCRequestHandler* handler
) {
    std::cout << "Caption start request received" << std::endl;
    // Host can approve or deny here
}
```